The CAIS onboarding rules in Anthropic's Claude for Financial Advisors plugin govern how Claude presents the example answer from CAISey, CAIS's assistant. Claude is told to show the answer in CAISey's words. Two parts are left out: CAISey's list of follow-up topics, and any line about how the information may be used.